Building a KMS key in your own AWS account and attaching it to a workspace is how customer-managed encryption keys (CMEK) work on Claude Platform on AWS. That route applies only to some organizations, and a glance at the Claude Console sidebar settles whether yours is among them. If **Account managed by AWS** appears there, use the Claude Platform on AWS steps. Without it, the instructions to follow are "Set up CMEK with AWS KMS."